**Q: Reading about zero data retention for Claude Managed Agents, I noticed the status comes with a remark about sessions being "stateful." What does that word mean here?**

It means a session keeps data after the work is done. In Claude Managed Agents (beta), a session is a stateful resource, and its transcript stays stored until you delete it.

That remark sits beside the zero data retention (ZDR) status, which is "Not eligible." One exception exists: self-hosted Managed Agents under Legacy ZDR. A session running in a cloud sandbox, meaning a `type: cloud` environment, falls outside that exception. Read together, the two statements tell you that a cloud session is not ZDR eligible and that its transcript lasts until you remove it yourself.